For offline tests, the developer of a coding interview practice site hand-writes sample edit requests, and she is unsure whether a realistic one includes the spaces at the start of an indented line.

Anthropic's syntax-error example for the text editor tool gives her a model to copy. There, `claude-opus-5-6` repairs a `for` line in `primes.py` that lacks its colon, sending this `str_replace` input:

```json
{
  "command": "str_replace",
  "path": "primes.py",
  "old_str": "    for num in range(2, limit + 1)",
  "new_str": "    for num in range(2, limit + 1):"
}
```

The four leading spaces appear in `old_str`, the text to replace, and again in `new_str`, the text that takes its place. Only the final colon differs between them. `old_str` must match the file exactly, including whitespace and indentation, and her handler should confirm that it matches one location only.